# How to join an MCP working group or interest group

The Model Context Protocol (MCP) project runs working groups, which build solutions, and interest groups, which discuss problems. You do not have to be a member of a group to take part in its work, and you may take part in as many groups as your time allows.

1. **Find the Discord channel.** The group's charter names it. Join it.
2. **Attend the call.** Group calls are listed on meet.modelcontextprotocol.io. The project's Antitrust Policy applies in every group meeting.
3. **Follow the agenda and notes thread** for the group.
4. **Volunteer.** Taking notes, preparing an agenda or facilitating a call is the quickest route in.
5. **Ask to be listed.** A Lead, the person who runs the group (called a Facilitator in an interest group), is who you ask to be recorded as a Participant. The WG Member level is different: it comes through a nomination process.

Member lists are stored in the access repository at https://github.com/modelcontextprotocol/access. That repository drives GitHub team membership and Discord roles.

One condition matters if you plan to write a Specification Enhancement Proposal (SEP). Open participation does not let you skip the working group that covers your topic. Discuss the SEP with that group first and get its agreement to sponsor the proposal. Only then can the pull request be marked ready for review.